**Converting a working `bedrock-invoke` config to `vertex-raw-predict`. What changes and what can I leave alone?**

Replace the `gateway` block and leave the `credentials` block as it is. On a self-hosted Claude Managed Agents server, `vertex-raw-predict` is the format for a gateway that accepts the `rawPredict` requests of Claude Models on Google Cloud (Google managed):

```yaml
inference:
  gateway:
    url: "https://llm-gateway.example.com/v1/projects/my-project/locations/global/publishers/anthropic/models/{model}:rawPredict"
    format: vertex-raw-predict
    model_map:
      claude-opus-5-6: "claude-opus-5-6"
      claude-sonnet-5: "claude-sonnet-5"
```

Two rules apply to this format. The `url` must end in `/{model}:rawPredict`, and a `model_map` value can't contain a colon. For authentication, the server sends your gateway's own credential and gets no Google credential, even though the request format is Google's.